**Diagnosing a miscounted quiet streak**

If a loop that reminds a silent Claude agent is tallying quiet steps incorrectly, check whether every `thinking` block in the responses is empty. That is what the Claude API returns when the thinking display is `"omitted"`, and a count built on such blocks is wrong. The loop needs thinking blocks whose text marks a progress update. That behavior comes from the beta `thinking-display-updates-2026-08-18` together with `thinking={"type": "adaptive", "display": "updates"}`, where the deciding field is `display`.